**Starting unrelated work in a Claude Code session**

After finishing an authentication fix in Claude Code, you may turn to something with no connection to it. The earlier discussion is still sitting in the context window, where it competes for space with the files Claude has to read next, and each new message carries a token cost for that old history. For a switch like this, Claude Code has a dedicated command, `/clear`:

```
/clear
```